**I gave my Design team a custom role with Cowork, but Cowork is switched off in our org settings. Shouldn't the role override that?**

It won't. On a Claude Enterprise plan, a custom role (a named set of capabilities you assign to groups of members) can only grant what the organization itself has turned on. When a feature is toggled off at the organization level, no custom role can give anyone access to it.

So any feature you want to control group by group has to be enabled organization-wide, and your roles then decide who gets it. You can review what is currently on or off in Organization settings > Capabilities. Enabling a feature there requires the Owner role. Build your custom roles before you switch the feature on, so they enforce access from the start.